**Claude chats let me attach really big files, so I figured projects do too. How much can I store in one?**

Classic projects in Claude have a lower per-file cap than the standard 500MB limit for chat uploads. Each file in a classic project can be at most 30MB. The project as a whole can hold up to 10GB of stored files. That 10GB total includes more than your own uploads, since copies that Claude creates, such as thumbnails, count toward it. Check which kind of project you have before relying on these numbers: they apply to classic projects, and the new version of projects has different limits.